A travel-planning startup builds itineraries with code that calls OpenAI's Responses API at `POST /v1/responses`. A developer wants to compare Claude's itineraries and assumes that changing the base URL, key and model name will cover it.

Those edits are necessary, but the endpoint has to change too. Claude's OpenAI SDK compatibility layer, which lets an official OpenAI SDK call the Claude API, does not support the Responses API. It works with Chat Completions at `POST /v1/chat/completions`, so the itinerary request must be expressed as a list of messages. In Python:

```python
import os
from openai import OpenAI

client = OpenAI(
    api_key=os.environ.get("ANTHROPIC_API_KEY"),
    base_url="https://api.anthropic.com/v1/",
)
response = client.chat.completions.create(
    model="claude-opus-5-6",
    messages=[{"role": "user", "content": "Plan two days in Lisbon."}],
)
print(response.choices[0].message.content)
```

This version sends the prompt to Claude Opus 5.6 through the supported endpoint.